**Which monday.com tools create or change work?**

Creating items and tasks corresponds to the tool `create_items_and_tasks`, while boards and projects have `create_boards_and_projects`. Workflows and approvals have `create_workflows_and_approvals`, dashboards and portfolios have `create_dashboards_and_portfolios`, and forms and intake have `create_forms_and_intake`. For updates there are `create_notifications_and_updates` and `create_update`, and changes to items, owners and status go through `update_items_owners_and_status`. All eight are part of the 24-tool set of the monday.com connector in the Claude marketplace.